**When the administrator's usual key does not work**

Tomasz administers his company's Claude organization and has an Admin API key saved in his scripts. He tries to reuse it to see which identity issuers are registered, and he wonders why that key is not enough.

The federation issuer endpoints in the Claude platform's beta organization API do not accept Admin API keys. Each one requires an OAuth access token with the `org:admin` scope. The rule covers all five operations under `/v1/organizations/federation_issuers`: Create, List, Get, Update and Archive. The two GET operations, List and Get, carry the same requirement as the three POST operations.

Tomasz needs to replace the key with an `org:admin` OAuth access token. He can get one by running `ant auth login --scope org:admin`, or from a workload identity federation rule.